# Five mistaken beliefs about switching off Claude's thinking

**"With thinking off, a `thinking` block in the response is a bug."** Claude Sonnet 5.5 turns thinking off with the type `"between_tools"`, and it still writes notes between its tool calls. These notes, called progress updates, come back as `thinking` blocks holding summary text. Keep them exactly as received and return them with the rest of the turn.

**"An empty `thinking` block means that content was lost."** On Claude Sonnet 5.6, progress updates longer than a sentence or two are hidden by default, and an empty block stands in their place. Setting the display value to show them makes the text appear.

**"A tool call is a tool call, wherever it appears."** Claude Opus 5 with thinking off can write a call into its ordinary text. A call in that position never runs, and it stays in the conversation history where later turns carry it along.

**"Every Claude model can be told to stop thinking."** Some models always think, Claude Sonnet 5.6 among them. On such a model you reduce thinking by omitting the `thinking` parameter and lowering `output_config.effort`. Having no thinking at all requires a model that can turn it off.

**"An error that says 'thinking is disabled' can't be about my `between_tools` request."** The Claude API rejects bad `"disabled"` and `"between_tools"` settings with a 400 `invalid_request_error`, and the wording "thinking is disabled" covers both types. A Claude Sonnet 5.5 request with `"between_tools"` and `xhigh` effort, for example, gets a message that the effort "is not supported when thinking is disabled on this model."